**Project tags and report lag**

Project tags, in beta and managed through the Claude Admin API, don't always reach reports the moment they change. For a while after an edit, a report can still show the tag's previous value, or it can show no value. If the change was recent, the step to take is to check the report again later. Only when the change wasn't recent do other causes need a look, such as usage that came before the tag.